A direct API integration, meaning a client that streams from the Claude Messages API over HTTP without an Anthropic SDK, has to process the server-sent events on its own. They come in this order:

1. `message_start`
2. For each of potentially multiple content blocks: `content_block_start`, potentially multiple `content_block_delta` events, and `content_block_stop`
3. One or more `message_delta` events
4. `message_stop`

`ping` events might be dispersed among them. Anthropic's guidance for streaming mode is to use the client SDKs.